**My main Claude Code session uses Code Mode. I've got a custom subagent restricted to Read and Bash. What does it need to use Code Mode too?**

Add `REPL` to its `tools` list. Code Mode is the experimental Claude Code feature in which Claude writes JavaScript that makes several tool calls in one step, and `REPL` is the tool that runs that code. When a subagent defines a `tools` list, `REPL` belongs in the list for the subagent to use Code Mode. For yours, the line becomes:

```yaml
tools: Read, Bash, REPL
```

Code Mode itself is turned on by starting Claude Code with the environment variable `CLAUDE_CODE_EXPERIMENTAL_CODE_MODE` set to `1`, either in your shell or in your user settings.